Some experimental features and new model capabilities on Claude Platform can be used before they are part of the standard API. The mechanism that grants this early access is the beta header. A developer who wants an agent in Claude Managed Agents to write multi-agent programs and start runs of them, a beta feature named dynamic workflows, uses the beta header `managed-agents-2026-04-01`.